A survey-analysis service scores the sentiment of feedback for 1,200 gyms. A developer has started a loop that creates one attribution record per gym and suspects it is overkill.

It mostly is. The service is a non-promptable offering on Claude Platform, offered with Enterprise Frontier Safeguards (EFS). In that case, one user profile marked as non-promptable can cover all of the offering's end customers, here the gyms, except those who must be eligible. Those are end customers who store their own safety data and review their own Safety Cases, and each needs a separate user profile. If two gym chains fall into that group, three profiles suffice: one shared and two separate.

Sharing has a consequence. A restriction or ban on a shared user profile affects every end customer it covers.